Priya, a solutions architect, has to estimate how much work it will take to script the setup of a support team's waiting lines, call recordings and geographic groupings in Zoom. She wants to know how many calls she is dealing with before she quotes a date.

The Contact Center API reference in the partner-built Zoom plugin of the anthropics/knowledge-work-plugins repository gives her the counts. It lists 35 operations under the Queues tag, 4 under Recordings and 7 under Regions. Every one of these paths begins with `/contact_center/` and sits under the base URL `https://api.zoom.us/v2`, so listing queues, for example, means calling:

```
GET https://api.zoom.us/v2/contact_center/queues
```

The reference mirrors the official Zoom API Hub OpenAPI document. It advises checking each operation's API Hub page for the exact scopes before implementation, because scopes are defined per operation.